An analyst may need to see how competing companies compare on performance and on valuation metrics, with the numbers drawn from more than one data provider. That comparison is the benchmarking use case of Claude for Financial Services. Connecting to providers calls for valid licenses alongside the product, and the product serves research and analysis without being a source of investment advice.